A bracket the plant has run many times is up for pricing again, and a manufacturing engineer asks why anyone would model it, and whether the design review can be dropped.

The `rfq-to-quote` skill in the Claude for Manufacturing plugin answers the two questions differently. It runs step 6, which pulls cost history and routings, before step 7, the design step, because a current-revision routing makes the design a cross-check and not the basis of the price. For a line with such a routing, step 7 is skipped unless the estimator asks for a cross-check.

The review stays. Gate 3, at step 8, is where the estimator confirms the design, and it is never skipped. A repeat part stops there too, on its routing and tolerances: the estimator sees the operation list it would be priced from and the tolerance reading.